An operations engineer at a market research firm wants a Ruby script that prints the ID of every message batch the team has submitted to the Claude API. Her first version reads one response and stops, so the report ends after 20 entries.

List methods in the Claude API are paginated, meaning that results come back a page at a time. The Anthropic Ruby SDK attaches an auto-paginating iterator to each list response, so successive pages don't have to be requested by hand. Calling `auto_paging_each` walks through the items and fetches further pages as needed, whereas `page.data` holds the items of the current page.

```ruby
anthropic = Anthropic::Client.new
page = anthropic.messages.batches.list(limit: 20)

# One item from this page
batch = page.data[0]
puts(batch.id)

# All items, fetching more pages as needed
page.auto_paging_each do |batch|
  puts(batch.id)
end
```